Which leftover session disks are at risk? A translation agency's platform engineer needs that answer for three environments before moving a glossary-building agent off release 0.16.0, and guessing from volume names is slow.

In self-hosted Claude Managed Agents on Kubernetes, upgrading from 0.16.0 or earlier can permanently delete the `/workspace` volumes of sessions that were deleted or lost in a restore. The dispatcher, which manages an environment's sandboxes, logs those sessions. While the old release is running, she runs this once per environment, replacing `cma` with its namespace:

```bash
kubectl -n cma logs deployment/cma-dispatcher --since=6m \
 | grep "could not check the claim's session" | grep "403 Forbidden"
```

The session appears after `session_id` on each line. These lines are written every 5 minutes, so a missing session means waiting and rerunning. She then copies the needed files with her own Kubernetes tools.